An upper limit on tool calls survives a move to Claude Fable 5.1 or Claude Opus 5.6, while the lower limit does not. Claude API code could obtain exactly one call per response by joining a forcing `tool_choice` (`any` or `tool`) with the flag that turns off parallel calls. These models reject the forcing types with a 400, so that combination is gone on them. What is left is the ceiling of one call, expressed as `{"type": "auto", "disable_parallel_tool_use": true}`. The application has to check for itself that a call was made.